**Q: Which Chat features should I show first, and which can wait? I was going to open with Projects.**

Anthropic's curriculum for Claude's Chat places Projects last. It sorts features by durability, or how long they affect your interactions, after establishing iteration through follow-up turns.

- **Basic:** iteration, model selection, file uploads and web search. Show these, then let people explore with their own tasks.
- **Middle:** Artifacts, thinking and effort, and connectors. Pair creation with format specification, and position higher effort as "when you want Claude to think harder."
- **Lasting:** Projects, custom instructions and memory. Show how a well-set-up Project changes every conversation in it.

The levels are a starting point, so adapt the features to match what your team actually uses.